# Union types in the Claude Messages API browser toolset

A union type is a type whose value is one of several named alternatives. The browser toolset of the Claude Messages API uses unions both for tool calls and for changes in browser state.

The larger of the two discussed here is `BrowserToolUseBlock`, which has 31 alternatives. Its definition begins with `BrowserNavigateToolUseBlock`, `BrowserListTabsToolUseBlock` and `BrowserNewTabToolUseBlock`, followed by 28 more. Those include the blocks for `switch_tab`, `close_tab`, `read_page`, `get_page_text`, `read_console` and `read_network`.

Browser tool use blocks follow a common outline. The `type` is `"tool_use"`, the `toolset_name` is `"browser"`, and the `id` is a string matching `^[a-zA-Z0-9_-]+$`. The `caller`, a `ToolUseCaller`, records who invoked the call, which is either the model directly or a server tool acting on its behalf. What varies is the `name` and the tool-specific `input`.

`BrowserGetPageTextToolUseBlock` illustrates the pattern. Its `name` is `"get_page_text"` and its input type is `BrowserGetPageTextInput`. The tool returns the visible text of a page as plain text and prioritizes article content, which makes it suited to text-heavy pages such as articles and documentation. The snippet below uses an illustrative `id` and omits `caller`.

```json
{
  "type": "tool_use",
  "id": "example_call-2",
  "name": "get_page_text",
  "toolset_name": "browser",
  "input": {}
}
```

The smaller union, `BrowserStateChange`, has four alternatives. `BrowserStateChangeTabOpened` is the one about tabs. The remaining three are about downloads: `BrowserStateChangeDownloadStarted`, `BrowserStateChangeDownloadCompleted` and `BrowserStateChangeDownloadFailed`.